`client.beta()` is the entry point for beta features of the Claude API in the Anthropic Rust SDK, which is itself in beta. Calls made through it use the types in `anthropic::types::beta`, such as `BetaMessageParam`. The specific beta is named on the params builder with `add_beta()`, which takes an `AnthropicBeta` value.

```rust
let question = BetaMessageParam::user("Hello, Claude");
let params = MessageCreateParams::builder()
    .model(Model::ClaudeOpus5_6)
    .max_tokens(1024)
    .messages([question])
    .add_beta(AnthropicBeta::ContextManagement2025_06_27)
    .build();
let message = client.beta().messages().create(params).await?;
```